**Our scripts run Claude Code in SDK mode, and I want the process to quit by itself once it has been idle for a while. Is there a switch for that?**

Set the `CLAUDE_CODE_EXIT_AFTER_STOP_DELAY` environment variable. Claude Code 2.0.35 added it to exit SDK mode automatically after an idle duration that you specify, and the changelog describes it as useful for automated workflows and scripts.

If your projects rely on `ignorePatterns`, note another change in the same version: 2.0.35 migrated `ignorePatterns` out of project config and into deny permissions in the localSettings.